**Timeline of a headless run with anthropics/cwc-long-running-agents**

This sequence combines the repository's example primitives, which come from an unmaintained event demo, with two optional patterns that its README lists.

**Before the loop.** In the optional planner agent pattern, a first session turns a one-line ask into `BUILD_PLAN.md`, which the loop runs against.

**Start of a pass.** The example wrapper tests `while grep -q '"passes": false' test-results.json`. If a feature in that contract file is still failing, a builder starts in a fresh context with `claude -p "Read PROGRESS.md and build the next unfinished feature per CLAUDE.md."`

**During the build.** The agent's activity lands on disk, and an operator can follow it with `watch` commands in a `tmux` grid. `tail -20 PROGRESS.md` shows notes, `git log --oneline -8` shows saved work, and `find screenshots -name "*.png" | tail -5` shows what the agent sees. `wc -l < .claude/.evidence-reads` counts evidence reads and returns to 0 after each gated write.

**At any moment.** Text placed in `STEER.md` at the project root reaches the agent once through `hooks/steer.sh`, which then clears it. An `AGENT_STOP` file in the same location makes `hooks/kill-switch.sh` halt every tool call.

**After the feature.** Because a builder shouldn't grade its own work, the wrapper captures `claude --agent evaluator -p "Review the most recent commit against its spec."` The subagent in `agents/evaluator.md` has no Write/Edit tools and never saw the build. It reviews the diff and screenshots and answers `PASS` or `NEEDS_WORK` with specific findings.

**End of the pass.** Unless the verdict's first line is `PASS`, the wrapper saves it to `NEXT_FINDINGS.md`.

**Across sessions.** In the optional unattended loop pattern, session length is capped and an outer script starts the next session, with the `ralph-loop` plugin as a reference.